**So in the Claude Cookbook's multi-agent latency example, how do the agents talk to each other? Does each helper have to remember to message its results back?**

It doesn't have to. In "Multi-agent teams under latency pressure and budgets", a helper's final answer is delivered to the lead automatically when the helper finishes.

Coordination runs on client-side tools, implemented in the recipe's own Python code and taken from the Async multi-agent orchestration cookbook. Every agent can call `send_message` and `wait_for_message`, which pass through an in-memory hub, the object that holds one run's shared state. The lead also has `create_subagents` for spawning helpers. Besides carrying messages, the hub keeps the per-agent tool-call counts and the run's log.